The `cache_control` field is the opt-in switch for prompt caching on Claude's Messages API, and it can go in two places. At the top level of the request it enables automatic caching; on individual content blocks it sets explicit cache breakpoints. A request that includes neither does not use prompt caching. This Python call takes the top-level route:

```python
response = client.messages.create(
    model="claude-opus-5-6",
    max_tokens=1024,
    cache_control={"type": "ephemeral"},
    system="You are an AI assistant tasked with analyzing literary works.",
    messages=[{"role": "user", "content": "Analyze the major themes in 'Pride and Prejudice'."}],
)
```